Funding a trial, supplying and supporting its sites, running monitoring and quality assurance, reporting on safety, and managing the electronic case report form (eCRF) and database all fall to one party. That same party files the IND/IDE (Investigational New Drug or Investigational Device Exemption) submission with its amendments, safety reports and annual reports, and closes the study with a final report, posted results and archiving. In Section 10.5, Key Roles and Study Governance, Anthropic's clinical-trial-protocol skill assigns this list, along with overall oversight, to the sponsor.